**Q: My manager keeps mentioning "Claude Platform OAuth." What does it do, and can I treat its endpoints as final?**

It lets people use their Claude account to approve whatever your product asks for. If your users already use Claude, they can sign up without creating another password, or pay for usage through their own Claude organization.

Don't treat the endpoints as final. Claude Platform OAuth is a Beta Service, meaning prerelease software provided under your agreement with Anthropic (the Commercial Terms of Service, for example) and the Service Specific Terms. Its endpoints, parameters, and behavior can all change while the beta lasts, and it might not be suitable for production use.